The Batch API applies a 50% discount to Claude Sonnet 4.6 requests, and the reduction covers input and output alike. Measured against the model's base rates of $3 per million input tokens (MTok) and $15 per MTok of output, batched work comes to $1.50 per MTok in and $7.50 per MTok out. A batch with 4 million input tokens and 1 million output tokens thus costs $13.50.